Claude for iOS has an App Store listing that can be opened directly at https://apps.apple.com/us/app/claude/id6473753684. Going straight to that address is an alternative to searching the App Store for "Claude by Anthropic". From the listing, selecting "Get" prompts the download of the app onto the iOS device.